# Design note: the credit token in client-side fallback

The refusal fallback middleware, a beta feature of the Claude SDKs, retries refused message requests on other models. A refusal can include a credit token, which the middleware forwards on the retry. Several settings determine whether a token exists and what happens when it is rejected.

**Getting a token.** The middleware adds the `fallback-credit-2026-07-01` beta to the requests that it handles. In Go and PHP this is unconditional. In Python, TypeScript, C#, Java and Ruby it is the default value of the `betas` option, and passing an empty list there sends no betas, leaving refusals without a token.

**Choosing models.** The fallback list, which has no default, no maximum length and the entry shape of the `fallbacks` parameter, accepts any model. Credit is narrower: a model outside the permitted fallback models answers at normal price with none. To switch the middleware off altogether, empty the fallback list. Emptying `betas` doesn't switch it off.

**Tolerating a bad token.** The token is sent with `mode: "best_effort"`, meaning that its failure doesn't cause the retry to fail. Go and PHP add a further safeguard on non-streaming calls: after a 400 error, a retry that had a token is sent once more without it before any error is raised. Python, TypeScript and Java raise the retry's error with no such resend.

**Observing the outcome.** TypeScript's `onError` option runs when a streamed refusal reaches application code, and its `kind` is `no_credit_token`, `chain_exhausted` or `request_failed`. By default it logs the error. PHP offers `onFallback`, unset by default, which receives the refused message, the entry and the entry's index ahead of each retry.